An in-house lawyer at a logistics company has a point of law that courts seem split on, and he wants the strongest arguments each way before advising his board. That request fits the `cocounsel-legal:deep-research` skill, which runs Westlaw Deep Research from the CoCounsel Legal plugin for Claude. The arguments on both sides of an unsettled question are one of its listed examples.

The skill covers any question answerable from caselaw, statutes, regulations, administrative materials, secondary sources, Practical Law documents and Current Awareness materials, including JD Supra. Its other examples are how courts have ruled on an issue or what authority supports or challenges a position; the elements or defenses of a claim, or the governing standard in a particular jurisdiction; and how a statute, regulation, or doctrine is being interpreted and applied.